A museum's web developer, Tomasz, wants each bot run labeled with the question that a curator typed in Slack, so the runs are easy to tell apart. Some curators write whole paragraphs, and he wonders whether he can pass their text through untouched.

He can't rely on that. The Claude Cookbook's Slack data analyst bot recipe (April 8, 2026) notes two rules for the `title` of a Claude Managed Agents session: it is capped at 80 characters, and it can't contain Unicode control or format characters. Slack sometimes inserts such characters into messages. The recipe's Python code drops everything that isn't printable and then cuts the result to length:

```python
title = "".join(c for c in question if c.isprintable())[:80]
```

Tomasz passes that value as the `title` argument of `client.beta.sessions.create`, the beta Python SDK call that opens the session. The untrimmed question still goes to the agent separately as a `user.message` event.